**How to pick the value to match on: Java SDK, Go SDK or chat completions**

A handler for linked billing refusals (Claude Platform OAuth, beta) branches on a different value depending on how the request was sent.

**Step 1: In the Anthropic Java SDK, catch the status class, then read the code.**

```java
try {
    // send the /v1/messages request
} catch (PaymentRequiredException e) {   // 402
    var code = e.errorCode();
} catch (PermissionDeniedException e) {  // 403
    var code = e.errorCode();
}
```

A class spans all errors with its status, so the code decides the branch. PHP uses the same two class names with `getErrorCode()`. The base names are `PaymentRequiredError` and `PermissionDeniedError` with `error_code` (`errorCode` in TypeScript). Ruby puts `Anthropic::Errors::` in front of them. C# uses `AnthropicPaymentRequiredException`, `AnthropicForbiddenException` and `ErrorCode`.

**Step 2: In the Anthropic Go SDK, start from the status number.** Every status arrives as `*anthropic.Error`, so the type tells you nothing about which one occurred. Check `StatusCode`, then `ErrorCode()`.

**Step 3: For `/v1/chat/completions`, drop the error code branch.** That endpoint doesn't send the code. Its `error.type` is `invalid_request_error`, and `error.code` carries the error type, such as `billing_error`. Match on the HTTP status together with `error.code`. Because the two `402` errors look alike there, as do the `403` errors, work through each error that fits.

**Step 4: Allow for the `401` exception.** A `401` for an access token keeps the `/v1/messages` form and the `request-id` header on both endpoints.